SEP-1046, a Model Context Protocol (MCP) proposal created on 2025-07-23, asked for two pieces of guidance in the MCP authorization specification besides the OAuth client credentials flow itself. First, the specification's overview would describe the different authorization flows and when each is applicable. Second, to address a common question, the specification would state that it defines baseline requirements and that implementers may implement other authorization scenarios beyond those it defines. The proposal is Final; the current MCP specification carries the authoritative wording.